Registering an in-process MCP (Model Context Protocol) server is something only an SDK host application can do. For that reason Claude Code 2.1.274 changed how it treats one kind of entry in `.mcp.json`, settings, plugins and agent files: it shows a warning and skips the entry. The entries affected are those declared with `"type": "sdk"`.